A worker attacking the last unproved step needs to see what that step is for, and needs a way to object if the derivation of the [GOAL] from it is flawed. So the task file includes that derivation, alongside the statement word for word, the judge's sketch as an optional suggestion, and the full text and proofs of earlier results, copied from answer files with cat or sed without paraphrase. The single file asks for a complete proof or an explicit counterexample. `/math-proof:siege`, a skill in the math-proof plugin, calls this the Closing rule.